The Claude Enterprise IP allowlist (beta) removes access to the organization for users outside its IP ranges in these apps:

- Claude in a browser, the desktop apps, and the mobile apps
- Claude Code, when users sign in with their Claude account
- Claude in Chrome, the Office add-ins, Cowork, and Remote Tools

Connectors and artifacts in these apps are included, except artifacts that a user shared outside the organization. Claude Design, Claude in Slack, and Claude Academy aren't covered.